# Timeline: a Zoom backend from app creation to post-meeting reports

This sequence follows an attendance-tracking backend that combines two patterns from the event-subscription guide in the partner-built Zoom plugin for Claude (anthropics/knowledge-work-plugins): webhooks and the Reports API.

**At app creation.** Webhooks, Zoom's server-side HTTP events, are configured now in the Marketplace portal. According to the guide, they are not enabled dynamically when a meeting starts, and no per-meeting subscription is created, because one subscription covers all meetings.

**At runtime, first step.** The backend gets the meeting. This begins the skill chain `zoom-rest-api` → `webhooks`. The guide rates webhooks as medium in latency, account-level in scope and low in setup complexity, and recommends them for standard backend processing.

**While meetings run.** Events arrive for every meeting in the account. Most Zoom event systems are account-level, which is why the guide calls subscribing to one specific meeting a misconception. The handler code filters events by meeting ID, completing the chain's second step.

**After the meeting ends.** The Reports API becomes useful. It returns historical data, so the guide gives it no latency rating. Its scope is account-level, its setup complexity is low, and it suits batch processing and analytics. Historical analysis uses `zoom-rest-api` only: get the meeting, then poll reports once the meeting is over. The guide's example fetches participants this way, with `token` holding the access token:

```javascript
const response = await axios.get(
  `https://api.zoom.us/v2/report/meetings/${meetingId}/participants`,
  { headers: { 'Authorization': `Bearer ${token}` } }
);
```